**Q: Our platform team issued the server certificate for our Claude Enterprise MCP tunnel themselves, so it must be fine as long as the dates are valid, right? The proxy still logs `tls handshake failed` for each request.**

Valid dates aren't the only condition. A server certificate that you supply has to meet the MCP tunnel certificate requirements, and missing one is a separate cause from expiry. When the line repeats for each request, Anthropic is rejecting the proxy's certificate.

Check the server certificate, then renew it with one that passes. Also rule out the other causes: a certificate authority that isn't active on the tunnel, or an underscore in the route name. Research preview tunnels need release 3.0.0 or later for this guidance.